**Which files turn a Sentry issue into a pull request**

Each Sentry issue gets its own Managed Agents session in the Sentry autofix quickstart from `anthropics/claude-quickstarts`, and the host, not the agent, opens the resulting pull request. Checking branch protection and creating the pull request are handled in `src/github.ts`. Starting the per-issue session, running the event loop, answering the agent's `open_pull_request` custom tool and performing the checks at startup all happen in `src/fixer.ts`.